Enabling the Text Editor Tool, as taught in the Claude Academy course on Claude with Amazon Bedrock, involves a change to the application's chat function, the function that sends requests to Claude. It has to accept the text editor version string as a parameter and include that value in the model configuration. The string passed must match the model; in Python, for Claude 4 and later:

```python
text_editor = "text_editor_20250728"
```

Earlier Claude models take `text_editor_20250124`.